**IT says the Okta email problem is sorted out. What do I run to get Claude Code working again?**

Once the Okta SSO/SCIM email mismatch is fixed and any cleanup is complete, re-run the single sign-on (SSO) login in the Claude Code CLI:

```bash
claude auth login --sso
```

If you belong to a Console organization, use this form instead:

```bash
claude auth login --console --sso
```

Then confirm that the email matches your provisioned seat. Claude matches an SSO login to a seat by an exact email string, so that comparison is the check that matters. The mismatch applies to Enterprise plans and Console organizations that use SCIM provisioning.